**Choosing between a custom loop and SDK help for Claude tools**

A team giving Claude a few tools through the Messages API has to decide who checks for the `tool_use` stop reason, runs each tool, shapes the results and retries. Doing all of that manually works, but it takes considerably more code. In most cases the team can hand the loop, result formatting and retries to the tool runner in Anthropic's SDK. A team whose tools are async cannot take that route, because the tool runner lacks support for them.